**Do I count tokens myself and enable Claude's compaction only on the turn where the chat gets too big? TypeScript, if it matters.**

No counting is needed. Send the same request on every turn, and compaction (beta server-side summarizing of earlier context) triggers by itself when input tokens reach the trigger, 150K by default.

```typescript
import Anthropic from "@anthropic-ai/sdk";

const client = new Anthropic();
const messages: Anthropic.Beta.BetaMessageParam[] = [];

async function chat(userMessage: string): Promise<string> {
  messages.push({ role: "user", content: userMessage });

  const response = await client.beta.messages.create({
    betas: ["compact-2026-01-12"],
    model: "claude-opus-5-6",
    max_tokens: 16000,
    messages,
    context_management: { edits: [{ type: "compact_20260112" }] },
  });

  messages.push({ role: "assistant", content: response.content });

  const textBlock = response.content.find(
    (b): b is Anthropic.Beta.BetaTextBlock => b.type === "text",
  );
  return textBlock?.text ?? "";
}
```

The second `push` stores the full content so that `compaction` blocks go back to the Claude API. The feature supports Fable / Mythos 5/5.1/5.2, Opus 4.6+ and Sonnet 4.6+.